# Glossary: terms for mixed-lifetime prompt caching on the Claude API

**Breakpoint.** A `cache_control` marker on a content block in a Messages API request. It marks the end of a prompt prefix that the API can cache.

**TTL.** The lifetime of a cache entry. `{"type": "ephemeral"}` gives the default of 5 minutes, and `{"type": "ephemeral", "ttl": "1h"}` gives one hour at additional cost.

**Mixed-TTL request.** A request containing both kinds of breakpoint. The API permits this only when the longer lifetime comes first: each 1-hour entry has to precede all 5-minute entries. A run of 1-hour breakpoints closed by one 5-minute breakpoint is a valid layout.

**Position `A`.** The token count at the prompt's last cache hit, or 0 when nothing hits. Tokens up to `A` are billed as cache reads. A hit on an entry cached with a 5-minute TTL is disregarded here when a later 1-hour `cache_control` block misses.

**Position `B`.** The token count at the last 1-hour `cache_control` block after `A`. With no such block, `B` equals `A`. The span `B - A` is billed as 1-hour cache writes.

**Position `C`.** The token count at the final `cache_control` block. The span `C - B` is billed as 5-minute cache writes.

**Miss beyond `A`.** If `B` or `C` is larger than `A`, that position is necessarily a cache miss.

**Coinciding positions.** When an early 1-hour breakpoint misses but the closing 5-minute breakpoint hits, `A`, `B` and `C` all land on that closing breakpoint. Both write spans are then zero, and the full cached prefix is charged as a read.

**Refresh.** Reading an entry that was cached with a 5-minute TTL starts its 5-minute lifetime over. This holds even when the request doing the reading now specifies `"ttl": "1h"`.